Four mistakes can spoil a prioritized sales call list: running full scoring when the owner's "pipeline" question only sought a status check, letting old engagement data push scores up, listing existing customers as leads, and suggesting meeting times that clash with calendar events. Anthropic documents all four in the gotchas file of lead-triage, a skill inside its Small Business plugin, which lives in the anthropics/knowledge-work-plugins repository on GitHub.